**We're rolling out Claude Desktop against our own cloud. Once a prompt leaves the laptop, whose rules apply to it?**

That depends on the provider you configured. Claude Desktop on third-party (3P) is the deployment mode that routes all model inference through a provider of your choosing, and once conversation content reaches that inference endpoint, its handling follows the provider rather than one policy shared by every 3P setup. If you picked Google Cloud's Agent Platform, Google Cloud governs data handling. If you picked Amazon Bedrock, Amazon Bedrock governs it. Other providers, such as Microsoft Foundry or Claude Platform on AWS, have different arrangements in which Anthropic handles the conversations, so check the specific provider before you commit to one.